**Brand-new workspace on Claude Platform on AWS, nothing configured, plain Messages API call. Where does that request get processed, and at what price?**

It lands in the Global inference geography, at standard pricing. An inference geography is the setting that decides where the model may run, and Global lets a request route to any data center that Anthropic operates worldwide.

Your call ends up there through a two-step fallback. A request with no `inference_geo` parameter takes the workspace's `default_inference_geo` when one has been configured, and with neither in place the value is `global`. The workspace's AWS region has no say in this. The other supported geography is US, which keeps inference in US data centers and carries a 1.1x pricing multiplier.